Zipping up the source tree and handing it to an agent before each task has become a chore for a developer of library catalog software. She would like the code to be waiting when the agent starts.

Self-hosted Claude Managed Agents can begin a session with the repository already cloned in its sandbox. In the request that creates the session, she adds a resource of type `github_repository` containing two things: the repository's HTTPS URL and an access token. Despite its name, this resource type serves any Git host, as long as the host is one she has allowed in the server's settings file.

One check comes first. Anyone who can commit to the repository can instruct the agent through the skills in its `.claude/skills` directory, so she reviews who has commit rights before attaching it.